**Q: I've been setting Bundle.type to "search" in my FHIR server, and I assumed that was a valid value. Is it?**

It is not in the list that Anthropic's `fhir-developer-skill` (anthropics/healthcare repository) gives. The closest value there is `searchset`. The skill lists nine values for Bundle.type:

```
document | message | transaction | transaction-response | batch | batch-response | history | searchset | collection
```

Two of them have a matching response type: `transaction` has `transaction-response`, and `batch` has `batch-response`. In the skill's table for FHIR R4, `type` is the only required field on Bundle, and the skill says that invalid enum values must return `422 Unprocessable Entity`.